Claude Mythos 5, whose model ID is `claude-mythos-5`, is an Anthropic model that goes to Project Glasswing participants. It is the same underlying model as Claude Fable 5 (`claude-fable-5`), with safeguards lifted in specific areas. Anthropic announced the two together: Claude Fable 5 is the version opened to all customers, and Claude Mythos 5 is the version for participants in Project Glasswing.